**Choosing a Claude model for high-volume content moderation**

Data volume is the first thing to weigh when picking a Claude model to moderate user-generated content. Where cost matters, a smaller model such as Claude Haiku 5.5 is an excellent choice because it is cost-effective. Anthropic's estimate for a large social media platform shows how wide the gap becomes at scale.

The scenario is a platform that receives 1 billion posts a month, each 100 characters long. Those 100B characters come to about 28.6B input tokens at an assumed rate of 1 token per 3.5 characters. If 3% of messages are flagged and each flagged message produces 50 output tokens, output adds up to 1.5B tokens. In MTok (millions of tokens), that is 28,600 MTok in and 1,500 MTok out.

| Model | Input rate | Input cost | Output rate | Output cost | Monthly total (USD) |
|---|---|---|---|---|---|
| Claude Haiku 5.5 | $0.10/MTok | $2,860 | $0.50/MTok | $750 | $3,610 |
| Claude Opus 5 | $5.00/MTok | $143,000 | $25.00/MTok | $37,500 | $180,500 |
| Claude Opus 4.8 | $5.00/MTok | $143,000 | $25.00/MTok | $37,500 | $180,500 |

How to read the table when deciding:

- If the monthly bill is a concern, start from Claude Haiku 5.5, whose estimated total is one fiftieth of either Opus figure.
- If the choice is between Claude Opus 5 and Claude Opus 4.8, this estimate does not separate them, since both come to $180,500.
- If your posts are longer or more numerous than the scenario assumes, redo the token arithmetic with your own numbers before comparing models.